**Trading extra API calls for retrieval accuracy**

Better retrieval on complex, context-dependent documents can come at a price in a retrieval-augmented generation (RAG) pipeline. Asking Claude to describe how chunks fit into their document means more API calls, and those calls increase cost and lengthen processing. The possible gain is a significant rise in accuracy where a chunk's surrounding context is important. Developers weigh this trade-off when deciding whether to adopt contextual retrieval.